Print `Anthropic::MessageCreateParams::ServiceTier::AUTO` with `puts` and you see the value of the symbol `:auto`. Pass the same constant to Sorbet's `T.reveal_type` and the result is `T.all(Anthropic::MessageCreateParams::ServiceTier, Symbol)`. Both results follow from a design choice in the Anthropic Ruby SDK for the Claude API: it doesn't depend on `sorbet-runtime`, which rules out `T::Enum` instances. Its enum values are always primitives when the program runs, and the SDK calls them "tagged symbols."